Finding practices that were approved since the previous check, but that the privacy policy does not reflect, depends on a stored date. Claude is told to take that date, along with the outputs folder path and policy document, from `~/.claude/plugins/config/claude-for-legal/privacy-legal/CLAUDE.md`, and to write a new Last policy sweep date there when finished. In between, it scans the newer files, compares their approved practices with the policy's commitments, and for each gap quotes the policy, explains the gap and proposes wording. This procedure is the sweep mode of policy-monitor, a skill in Anthropic's privacy-legal plugin.